**Look into timing: default, row 6, rows 10 and 11**

Look into, the verdict for a mismatch that may need a person in the Compliance API's daily Security posture check, has three timings:

- Default: act only when the next run that reads the organization shows it again.
- Row 6 of the decision table, where a failing check may be shown as Passed: act at once.
- Rows 10 and 11, where your store lacks an activity: follow the placeholder rules instead of waiting for a repeat.